Kofi's teammate already uploaded the museum's exhibit label guidelines to their Claude Platform workspace with the Python SDK. Kofi holds the resulting ID but cannot see where it goes in his request.

The guidelines are a Skill, a folder built around a `SKILL.md` instruction file, and a Skill attaches through the container configuration of `messages.create`. Inside `container` sits a `skills` array, and every entry names a `skill_id` and a `version`. With the Anthropic Python SDK, where `skill` is the object returned by `client.skills.create`, an uploaded Skill is attached like this:

```python
container={
    "skills": [
        {
            "type": "custom",
            "skill_id": skill.id,
            "version": "latest",
        }
    ]
}
```

Kofi passes this `container` argument to `client.messages.create`. The same call must also turn on the code execution tool (`code_execution_20250825`), because on the Claude API Skills run in that tool's container.